The balance that a treasury accountant sees on the blockchain does not match the one in his books, and he wants to find where they part. The tres-report-advisor report catalog, from the TRES Finance plugin for Claude Code, assigns on-chain vs. book discrepancies to the Historical tabs of the TRES Finance Ledger Reconciliation report.

That same report has four other listed uses: month-end close sign-off through the pass/fail result on its Summary tab, roll-forward validation, a full-package auditor deliverable, and slippage investigation. If he needs another angle, the catalog names three related reports. Asset Roll Forward is a simpler quantity check, Cost Basis Roll Forward is the cost basis version, and Asset Balances Archives supplies point-in-time snapshots.